**Q: Claude Code clones every git submodule in a plugin marketplace repo, doesn't it? We had a huge one that made the clone time out.**

That describes versions before v2.1.295. Those versions fetch every submodule in the marketplace repository, including nested ones, so one large submodule can keep Claude Code fetching past the clone timeout.

In Claude Code v2.1.295 or later, cloning a marketplace repository fetches only the submodules that hold plugin files. A big submodule unrelated to your plugins is normally skipped. Newer versions still fetch everything when they can't tell which submodules hold plugin files, for example when `.gitmodules` is unreadable or a `SKILL.md` sits at the root. A root-level plugin (`"source": "./"`) that points into any submodule also brings in all of them. Adding the marketplace with `--sparse` fetches no submodule, on older versions as well.